"Do NOT silently fabricate a lesson." This warning applies when a teacher's math lesson cannot be read, either because an uploaded file is unreadable or because a link fails to load or yields unusable content. Claude is to state the error plainly and ask the teacher to share the file again, paste the lesson text or upload it. When reading succeeds, Claude confirms the grade level, subject, standard, learning objective and structure of the lesson. These instructions are Scenarios B and B2 in the math reference of Anthropic's `k12-lesson-differentiation` skill.